The write-spec skill, which belongs to Anthropic's product-management plugin in the knowledge-work-plugins repository, gives Claude four instructions for every requirement in a product requirements document (PRD). Claude is to write a clear, unambiguous description of the expected behavior, include acceptance criteria, note any technical considerations or constraints, and flag dependencies on other teams or systems. These apply to each requirement, whether it is rated Must-Have (P0), Nice-to-Have (P1) or Future Considerations (P2).